**Q: Is there any way to pull what people in our org have typed into their personal preferences, through Anthropic's Compliance API?**

Yes. Anthropic's Compliance API has an endpoint that lists organization members' personal preferences, meaning the preferences that a member has written in their settings. The request uses the GET method, and the path contains an `{org_uuid}` placeholder for the organization:

```
GET /v1/compliance/organizations/{org_uuid}/user_preferences
```

The API reference titles the operation "List organization members' personal preferences" and places it under User Preferences. Keep in mind that the endpoint is in beta. Its response type is called `UserPreferenceListResponse`.